**"Needs input" requests from unattended background sessions in Claude Code**

A background session in Claude Code can be running with no client attached to it. Version 2.1.216, released on July 20, 2026, handled that case for two slash commands by leaving a "needs input" request waiting in the agent view, where the user could find it. The two commands covered by the change were `/install-github-app` and `/mcp`.